Writing a runbook for three services at a language school, an engineer finds that one debugging recipe won't cover them all. The flashcard generator reads its token from a file, the essay-feedback tool fetches its token in code, and the pronunciation-tip service fetches in code but has no Python.

All three use Workload Identity Federation to exchange JWT-SVIDs (short-lived tokens from Idira Secure Workload Access) for Claude API access, and the way to read a token's claims follows the setup:

- With spiffe-helper, which keeps the token in a file, decode the file at `ANTHROPIC_IDENTITY_TOKEN_FILE` with `jq`.
- With a token provider, a function that fetches the token from the SWA Agent, set `SPIFFE_ENDPOINT_SOCKET`, then fetch a JWT-SVID and decode it.
- Where Python can't run, make a test call and read the claims on the Claude Console's **Authentication events** tab.

A JWT-SVID never goes into a web-based decoder.